Claude Opus 4.5 Migration is a plugin listed in the Claude marketplace, where it carries the Anthropic verified label. Its job is to migrate code and prompts to Claude Opus 4.5. The starting points it covers are the Sonnet 4.x models and Opus 4.1, and the migration applies to a project's prompts as well as to its code.